Marcus holds the Owner role in his university's Claude Enterprise organization, which is on usage-based billing. He has adjusted spending limits and browsed the usage charts without trouble, but when a data engineer asks him for a key to pull the numbers into the team's warehouse, he finds he can't issue one.

The two senior roles differ on this point. Either an Owner or the Primary Owner can change spend controls and access all analytics. The Analytics API, which delivers those analytics as data for an organization's own tools, is more restricted: only the Primary Owner can turn it on and create its key. Marcus needs to ask the Primary Owner to do both. In the meantime, his Owner role still lets him change the spend controls and view everything in Analytics.